# Multiple restore points in the Python Agent SDK

With file checkpointing enabled, the Claude Agent SDK treats every prompt that starts a turn as a checkpoint, named by its user message's UUID. A session with several prompts therefore has several places to return to. Consider a session whose first prompt refactors a file and whose second adds tests. Rewinding to the second prompt's checkpoint removes the tests and leaves the refactor in place.

To have that choice, a program records every checkpoint in a list along with metadata such as a description and a timestamp, then selects one after the session has finished.

```python
@dataclass
class Checkpoint:
    id: str
    description: str
    timestamp: datetime

# Inside: async for message in client.receive_response():
if (
    isinstance(message, UserMessage)
    and message.uuid
    and message.tool_use_result is None
    and message.parent_tool_use_id is None
):
    checkpoints.append(
        Checkpoint(
            id=message.uuid,
            description=f"After turn {len(checkpoints) + 1}",
            timestamp=datetime.now(),
        )
    )
if isinstance(message, ResultMessage) and not session_id:
    session_id = message.session_id
```

The four-part condition keeps tool results out of the list, since their UUIDs are not checkpoints. UUIDs reach the stream only when the options include `extra_args={"replay-user-messages": None}` alongside `enable_file_checkpointing=True`. The session ID comes from the `ResultMessage`.

Rewinding later means resuming the session in a fresh client that also has checkpointing turned on. An empty prompt opens the connection, and the rewind call goes inside the response loop:

```python
target = checkpoints[0]
async with ClaudeSDKClient(
    ClaudeAgentOptions(enable_file_checkpointing=True, resume=session_id)
) as client:
    await client.query("")
    async for message in client.receive_response():
        await client.rewind_files(target.id)
        break
```

Any entry in the list can be the target. The rewind changes files on disk and leaves the conversation history untouched. It covers edits made with Write, Edit and NotebookEdit, and it does not cover subagent edits.